A dashboard that labels each Claude Fable 5.2 reply with the model that served it needs two checks when the Claude API's beta `fallbacks` parameter is in use. First, did a backup model run? Second, did the turn end in something other than a refusal, given that the backup can also decline?

```python
iterations = response.usage.iterations or []
backup_ran = any(entry.type == "fallback_message" for entry in iterations)
if backup_ran and response.stop_reason != "refusal":
    served_by = response.model
```

In Python, the first check looks for `fallback_message` among the usage iterations. It is preferred over scanning for `fallback` content blocks, which sticky turns never carry.